**Where the MCP tunnel proxy's values are set**

In the reference Docker Compose deployment of a Claude Enterprise MCP tunnel, the proxy listens on port 8080 (`listen_addr: ":8080"`), logs at info level (`log_level: info`), and has a 30-second shutdown timeout (`shutdown_timeout: 30s`). It reads its server certificate from `/data/tls.crt` through `tls.cert_file` and its key from `/data/tls.key` through `tls.key_file`. An unrecognized key in its config is refused, which results from `local_tunnel_client: true`. Internal servers are named under `routes`, for example `docs: http://docs-mcp.example.corp:8080`, and their IP ranges go under `upstream.allowed_ips`. All of these settings live in one file in the deployment directory, `config/mcp-proxy.yaml`.